**Q: What does `drop_block` do to prompt caching? Total loss?**

Partial loss. When a history-editing check results in `drop_block`, the Claude API removes that thinking block for the request. The same happens in other cases, for example when a thinking block is replayed to a model that can't read it. The messages cache, which covers the conversation history, changes from the dropped block's position onward. The tools cache and the system cache remain intact.

Unlike tool, system-prompt or effort changes, a dropped block has no cache-preserving alternative. What keeps the cache whole is avoiding the drop: thinking blocks that the receiving model can read, passed back unchanged, don't disturb it.